Dmitri leads business development at a dental supplies distributor. To get a market estimate from Claude, he has been copying paragraphs out of old reports and pasting them into the chat one at a time, and the company slide template never makes it in at all.

Claude Cowork can be given the material directly. The steps are:

1. Download Claude Desktop and start a Cowork session.
2. Select **Work in a folder** in the chat bar, which gives Cowork access to existing research, company data or templates.
3. Use the **+** button to add individual files, such as a single report stored elsewhere.

Dmitri can put the reports, sales data and template into one folder and select it. Including all of it is worthwhile, because the more context Claude receives, the more targeted the analysis becomes.